**Q: The Errors tab in Claude Code's `/plugin` panel says `Executable not found in $PATH` for my TypeScript language server. I'm fairly new to this. What are the steps to fix it?**

There are three steps. A code intelligence plugin relies on a language server binary that you install yourself, and Claude Code launches it by command name from your `PATH`.

1. Install the language server binary.
2. In the terminal you start `claude` from, confirm the binary is on the `PATH`:

```shell
which typescript-language-server
```

3. Start a new Claude Code session.

If the server still doesn't start, run `claude --debug` and look in `~/.claude/debug/<session-id>.txt` for `LSP server <name> failed to start: <reason>`.